**Q: Isn't effort purely a thinking setting? I was surprised that my Claude Fable 5.2 agent made a different number of tool calls after I changed it, while the answers stayed about as long.**

Both observations are expected. On Claude Fable 5.2, the effort level sets four things: how much the model thinks, how many tool calls it makes, how long a turn takes, and how many tokens it uses. Tune it alongside your prompt rather than as an afterthought.

Reply length is mostly outside its reach. Effort has little effect on how long the assistant's responses are, so if you want them shorter, longer, or in a different tone, say so in the prompt.